Getting Claude Code clients to connect to an organization's Claude apps gateway on first boot takes a configuration change on the client machines. The file to edit there is `managed-settings.json`. Anthropic's rollout instructions for the gateway, published June 29, 2026, name two parameters for the administrator to configure in that file: `forceLoginMethod` and `forceLoginGatewayUrl`.